**I just installed the code-modernization plugin for Claude Code and have no idea which command to run first. Is there a starting point?**

Start with `/code-modernization:modernize`, which version 1.0.0 of the plugin introduced as its front door. It asks what you want done with your code, and it asks only once, writing the answer to `analysis/<system>/INTENT.md`. After that it shows you the road ahead and gives you the exact first command to run. If your code is somewhere else, you don't have to copy it in, because the `--source <path>` option links it:

```
/code-modernization:modernize --source <path>
```